Ben, a QA tester, receives a checklist for a new Model Context Protocol (MCP) server: run each tool, read the resources, try the prompts, and confirm that tasks can be cancelled. He expects to need a test script for each item.

The MCP Inspector's TUI client, its terminal interface, has a tab for each:

- **Resources** (`r`) browses and reads resources.
- **Prompts** (`m`) lists prompts and renders them with arguments.
- **Tools** (`t`) views tools and executes them with form-like inputs.
- **Subscriptions** (`u`) subscribes to and unsubscribes from resources.
- **Skills** (`k`) lists the server's skills and verifies their digests and frontmatter.
- **Tasks** (`s`) lists tasks, fetches their results, cancels them, and clears finished ones.

Subscriptions, Skills, and Tasks appear only once a connected server supports them (resource subscriptions, the skills extension, and Tasks respectively), so Ben connects with `c` before looking for them.